For dynamic filtering, the Claude API has no opt-in step. The feature, where Claude 4.6 and later models (Fable and Mythos included) filter search results with code before they enter the context window, is part of web search and web fetch versions dated `_20260209` or later. It turns on by itself. The request below sends no beta header and declares no `code_execution` tool, and it needs neither.

```json
{
  "tools": [
    { "type": "web_search_20260318", "name": "web_search" },
    { "type": "web_fetch_20260318", "name": "web_fetch" }
  ]
}
```